Agents (`agents/*.md`) and hooks (`hooks/hooks.json`) in a Claude plugin load in Cowork and in Claude Code. Chat, meaning conversations in claude.ai on the web, in the Claude desktop app, and in the mobile apps, ignores both components and skips them. The one exception is a chat conversation with the unified Claude experience, where a plugin's agents and hooks are not ignored.